Not everything survives a measured latency search on a Claude API workload, the kind that tests sets of changes on an eval against several model, effort and thinking settings. Some candidates are dropped by the first pass, and others are left out. The report accounts for both, and for a drop it gives the number behind the decision, so a reader sees the figure and not only the outcome. All of this is collected in the section named "combinations by configurations".